Lakebase Postgres, Managed Better Auth, Realtime, Object Storage, Functions, the Data API and AI Gateway appear together in one Claude marketplace listing, as the backend services that a single plugin covers. All seven belong to a Neon backend. The plugin whose listing names them is called Neon, and it works through the Neon MCP Server and the Neon agent skills.